Calling Anthropic's Compliance API with a Developer API key (`sk-ant-api03-...`), or leaving the key out entirely, fails in a way that looks like a missing resource. On most endpoints the status is 404, the error type is `not_found_error`, and the message is only `Not found`, with no resource named. The cause is the credential. Among API keys, the Compliance API takes just two kinds: Console Admin API keys, prefixed `sk-ant-admin01-`, and Compliance Access Keys, prefixed `sk-ant-api01-`.